**Can I get `TodoWrite` rather than the Task tools?**

Yes: set `CLAUDE_CODE_ENABLE_TASKS=0`. Wherever task tracking is available, Claude Code supplies the four Task tools (`TaskCreate`, `TaskGet`, `TaskUpdate` and `TaskList`). With that variable set to `0`, it supplies `TodoWrite` in their place, so you get one set or the other.

The setting chooses between the two sets only where the tools are available to begin with. From Claude Code v2.1.268, bundled in the TypeScript Agent SDK from v0.3.268, they're available by default only on Claude Opus 4.7, Claude Sonnet 4.6, Claude Haiku 4.5 and earlier models. Other models, unrecognized model IDs included, require you to opt in.